An old trading system is slowing down a brokerage, and its technology director wants outside builders who know capital markets and can help bring Claude in along the way. Among the service partners on the Claude Marketplace, 28Stone Consulting sits in the Select tier and focuses on this field. Founded in 2011, 28Stone builds custom software for capital markets and financial services. Its listed work runs from electronic and hybrid trading platforms to modernizing and migrating legacy systems, and it serves the sell-side, the buy-side, market venues and brokers. A broker with an aging platform falls within both the client types and the kind of project that 28Stone names.